Rewriting, keeping or erasing the descriptive text on a Claude API service account takes three different request bodies:

```json
{ "description": "Deploys from CI" }
```

That body swaps in new text, whose length may not exceed 2000. A body without the key, such as `{}`, keeps the existing text. A `null` value erases it, and the stored result is an empty string rather than null. All three behaviors belong to the optional `description` parameter of the Update Service Account endpoint.